SEP-2577, the Model Context Protocol (MCP) proposal created 2026-04-14 and now Final, sets two rules for implementations that meet the deprecated roots, sampling or logging capabilities during the deprecation period. The first is a requirement: they MUST still handle those capabilities correctly. The second is a recommendation: they SHOULD emit a warning when a deprecated capability is negotiated, for example in logs or in developer tooling.